Before a meeting, a senior lawyer has twenty minutes to check the legal citations in an AI-drafted contract memo. He wants to know which ones to examine first.

The vendor-agreement-review skill in Anthropic's claude-for-legal repository has Claude tag every cited statute, regulation or case with its origin:

- `[Westlaw]`, `[statute / regulator site]` or the MCP tool name marks a citation retrieved from a legal research connector.
- `[web search — verify]` marks a web-search citation.
- `[model knowledge — verify]` marks a citation recalled from training data.
- `[user provided]` marks a citation from the counterparty draft or house files.

The skill states that citations tagged `verify` carry higher fabrication risk and should be checked first, so those are where he starts. It also tells Claude never to strip or collapse the tags, which keeps each citation's origin visible in the memo.